**Registry listings for MCP servers**

A registry listing shows that a Model Context Protocol (MCP) server package is hosted somewhere. It is not an endorsement. Docker Hub, ghcr.io, npm, PyPI, and NuGet will host almost anything, and neither popularity nor a good name guarantees that a package is safe or current. Curated MCP catalogs go further than open registries, but they describe their own vetting as best-effort. Curation lowers the risk of a bad install without taking on accountability for what you end up running on your machine.